**Between tool turns my Claude agent has to go off and process a job queue that has nothing to do with the conversation. The tool runner feels like the wrong shape. Am I misusing it?**

Your instinct is sound. The SDK tool runner is organized around per-turn hooks: each iteration yields the assistant message before the tools run, and you can intervene there to inspect results, modify them or change parameters. Control flow that doesn't fit those hooks, such as interleaving unrelated work mid-loop, is an accepted reason to write a manual agentic loop on the Claude Messages API.

A second accepted reason is release status. The tool runner is in beta, so a team that would rather not take a beta dependency can own the loop instead.